**Can I use the Claude Enterprise IP allowlist as a kill switch for someone's activity?**

Not a complete one. The allowlist (in beta) cuts off a blocked user's access, but work already set in motion carries on.

A task that Claude is working on in a chat when the block begins can continue for up to 24 hours, and the user can't open or control that chat from outside the list. Cloud scheduled tasks have no time limit: they keep starting runs on schedule or on GitHub events. That holds for scheduled tasks in Cowork, those in the unified Claude experience, and Claude Code cloud scheduled tasks. From outside the list, the user can't open or change those scheduled tasks in the Claude apps.